# Code review: a result handler for the TypeScript Claude Agent SDK

The change under review reports every result message without model turns as an error. `reportError` is the application's own function.

```ts
function onResult(result) {
  if (result.num_turns === 0) reportError(result);
}
```

**Comment 1: `num_turns: 0` can be normal.** Version 0.3.274 made queued background-task completions share one model call. Every completion still produces its own `result`, yet all of them except the last arrive empty with `num_turns: 0`. Three queued completions would trigger two false errors here.

**Comment 2: recognize local commands.** A turn can run a slash command without entering the model loop. Version 0.3.268 added `local_command` to the result of such a turn, and it holds the command's name.

**Comment 3: log the order.** `result_index`, also from 0.3.268, gives the result's position in delivery order within the run. Counting starts at 0.

**Comment 4: mark re-runs.** Version 0.3.268 added `resume_reason` to assistant, stream-event and result messages. At that release it was set only on the automatic re-run of a turn that a host restart interrupted, and `user_message_uuid` on the re-run named that turn's last user prompt. Version 0.3.290 extended these fields to turns that a restarted worker resumes from a permission answer or from tool calls still in flight.

**Comment 5: usage data is on another message.** For a headless `/usage`, read `usage_report` on the assistant message that delivers the result (added in 0.3.273). Its type, `SDKUsageReport`, holds session totals, the plan's usage rows as the server sends them, and extra usage.